Scanning a brief before a client meeting, an advisor sees gaps in the tables. He needs to know which gaps might still be filled and which the platform has already answered without.

The `alts-brief` skill in Anthropic's Claude for Financial Advisors plugin uses two markers for a cell with no figure, in both its position table and its metrics table, and never guesses.

"not available" means a platform answered and does not hold the field, or did not state it when asked. A line under the table names the field and gives the platform's reason.

"— pending [source]" means nothing has answered for the figure yet. Here [source] names what would supply it: a platform not yet connected, a `PARTIAL` read, a call that returned an error from the platform, a fund document, or the advisor.